**Logging the status, URL and body of a failed Zoom API call**

Three details get recorded for a failed Zoom API call in the debugging tips of the partner-built Zoom plugin for Claude, published in Anthropic's knowledge-work-plugins repository: the response status, the request URL and the error body. After logging them, the code throws the error again so that it is not swallowed.

```javascript
error => {
  console.error(`<- ${error.response?.status} ${error.config?.url}`);
  console.error('Error:', error.response?.data);
  throw error;
}
```

The plugin's testing guide registers this function as the error handler of an axios response interceptor, through `axios.interceptors.response.use`.